**Q: Our Owner turned on Skills, but I still can't make my own skill in Cowork, and I can't find the option where Claude learns by watching my screen. We use the HIPAA configuration. What's missing?**

A second setting is probably missing for the first problem. With the HIPAA configuration applied to Claude Code (local mode) and Cowork (local mode) on a HIPAA-ready Claude Enterprise plan, creating skills in Claude and Cowork needs both Skills and User-created skills turned on by an Owner, in the "Policy" tab of Organization settings > Plugins & skills. Skill creation is not covered under Anthropic's Business Associate Agreement (BAA). The screen-watching option is called Record a skill in Cowork, and it is not available at all under this configuration.